**Exercise: find the bugs in a refusal check for Claude Managed Agents (Python)**

Each function below receives a parsed `session.status_idle` event as a dictionary and should return `True` when the turn was refused. Decide what is wrong with each before reading on.

```python
def attempt_a(event):
    return event["stop_reason"] == "refusal"

def attempt_b(event):
    return event["stop_reason"]["type"] == "refusal"

def attempt_c(event):
    return event["stop_details"]["type"] == "refusal"
```

**Attempt A** borrows the Messages API test, where a response carries `stop_reason: "refusal"` directly. Claude Managed Agents nests the value under `type`, so comparing the outer field with a string never matches.

**Attempt B** reads the right path but stops too early. A turn whose `stop_reason.type` holds something else still counts as refused when `stop_details.type` is `refusal`. This function returns `False` for such a turn.

**Attempt C** raises a `TypeError` on normal turns, because `stop_details` is `null` (Python's `None`) whenever a turn wasn't refused. Returning `False` on `None` would stop the crash but leave a gap, because the refusal may appear only in `stop_reason.type`.

**Solution**

```python
def was_refused(event):
    reason = event.get("stop_reason") or {}
    details = event.get("stop_details") or {}
    return "refusal" in (reason.get("type"), details.get("type"))
```

**Follow-up question.** What does a wrong `False` cost? A refusal stops the current turn and puts the session in the idle state. An application that reads "idle and not refused" as "work completed" would move on and treat an unfinished task as done.